An assertion letter and a risk memo are the two destinations an infringement triage can head toward, and the user's posture picks between them. Someone worried that "we might be exposed" is steered to the risk memo, while someone saying "mine's being copied" is steered to the assertion letter. The factors walked are symmetric in both cases. This is why Claude asks about posture during intake under `infringement-triage`, a skill in Anthropic's claude-for-legal ip-legal plugin.